**NodeLocal DNSCache is incompatible with a `closed` sandbox that can reach it**

NodeLocal DNSCache is a DNS server on the Kubernetes node, and it can also answer at the cluster DNS address. A self-hosted Claude Managed Agents sandbox in `closed` egress mode doesn't start on any kind of cluster if it can reach such a server. Turn NodeLocal DNSCache off, or LocalDNS if you run Azure Kubernetes Service (AKS), then update any `gke.dns` value in `cma-values.yaml` so it matches. AKS also has requirements of its own for `closed` mode, which must be met first.